A platform engineer built a Claude Code plugin that should make Claude search a repository first and open the config file afterward. Counting calls tells him that both steps happened but says nothing about sequence.

Sequence is the job of the `tool_order` grader in Claude Code plugin evals, which `claude plugin eval` runs as a pass/fail check. It takes `before` and `after`. Each is either a tool name or `{ tool, input_match }`, which narrows the match to calls with particular input.

```markdown
---
type: tool_order
before: Grep
after: { tool: Read, input_match: "config" }
---
```

The grader passes under two conditions together: both tools were called, and the first matching `before` call precedes the first matching `after` call. A run that skips either tool fails. Only the first matching calls are compared, so a `Grep` that first appears after the matching `Read` fails the check.